openpyxl, python-docx, python-pptx and pypdf are the document libraries among the common Python packages in a Claude Managed Agents (beta) cloud sandbox, the Anthropic-managed container used by `cloud` environments. NumPy, pandas and Matplotlib accompany them as data libraries. All seven are installed solely for the default interpreter, `python3`, which is Python 3.11. The sandbox's other interpreters, Python 3.10, 3.12 and 3.13, do not come with them pre-installed.